An engineer at a logistics company writes an internal admin script. It needs to call routes that concern the whole Anthropic organization, and she cannot tell which workspace ID belongs in the address.

None does. On Claude Models on Google Cloud (Anthropic managed), the Anthropic-run Claude API reached through a Google Cloud project, three groups of routes use a base URL without the workspace: organization-level routes under `/v1/organizations/`, user profile routes under `/v1/user_profiles`, and routes under `/v1/compliance/`. They need no workspace ID, and their base URL is:

```text
https://claude.googleapis.com/v1/projects/{project}/locations/global/claudeOrganization/invoke
```

If the script uses the SDK client for this offering, which is in beta, she can skip her own routing logic. As long as she doesn't set the base URL, the latest version of the client picks, for each request, either this URL or the workspace-scoped one ending in `/workspaces/{workspace}/invoke`.